A spreadsheet that models Claude computer use with 466–499 system prompt tokens plus around 735 input tokens per tool definition will be wrong for requests that declare `computer_toolset_20260801`, whose default overhead is about 4,500 input tokens. Those smaller values describe the earlier tool versions only, namely `computer_20251124` and `computer_20250124`. The 735-token figure was measured with the second of these, `computer_20250124`.